An outdated trail-closure note keeps resurfacing in a ski resort's guest assistant. The agent removed the file, and moments later an operator stopped the session's work item. New snow reports from that session survived, yet so did the removed note.

That matches how memory stores behave in self-hosted sandboxes on Claude Managed Agents (beta). Stopping the work item, or stopping the worker gracefully mid-session, still uploads new and changed files and removes the store directories. It sends no deletions. A memory that the agent deleted therefore remains in the store unless an earlier sync had already deleted it there. The operator can check for such leftovers in the Claude Console.

Killing the worker is worse than stopping it. A killed worker runs no teardown: unsynced edits are lost, and the store directories stay on disk.